Writing a unit test for a warehouse inventory lookup, a developer wants one hand-checked example of how eight decimal vector values collapse into a single small integer. The tool finds item descriptions for Claude using embeddings from Voyage AI, an outside provider, as Anthropic offers no embedding model.

This is binary quantization, requested on supported Voyage AI models with `output_dtype` set to `binary` or `ubinary`. A value less than or equal to zero becomes 0, and a positive value becomes 1. Each group of eight bits is packed into one integer with the leftmost bit most significant.

The values -0.03955078, 0.006214142, -0.07446289, -0.039001465, 0.0046463013, 0.00030612946, -0.08496094 and 0.03994751 give 01001101. The test should expect 77 for `ubinary`, which reads the bits directly as `uint8`. For `binary` it should expect -51, an `int8` from the offset binary method: 77 - 128 = -51.